# Code review: a Kubernetes Job for on-demand runners

A teammate's `spawn-runner` hook creates one Job per Claude Code self-hosted runner behind the Agent Proxy (public beta). The submitted pod template:

```yaml
spec:
  containers:
    - name: runner
      command: ["sh", "-c", "echo <base64-secret> | base64 -d > /tmp/secret && ..."]
```

**Blocking: the secret is in arguments.** Encoding doesn't make this acceptable. The secret that a runner starts with travels as a file, and `--environment-secret-file` takes its path, which may appear in arguments. Copy the file named in `CLAUDE_RUNNER_WORK_ORDER_FILE` during the hook, since the orchestrator deletes it once the hook exits.

**Blocking: no non-root settings.** The image needs a `claude` user with UID 1000, `USER 1000:1000`, and no `sudo`. The template needs:

```yaml
spec:
  automountServiceAccountToken: false
  securityContext:
    runAsNonRoot: true
    runAsUser: 1000
    runAsGroup: 1000
    fsGroup: 1000
    seccompProfile:
      type: RuntimeDefault
  containers:
    - name: runner
      securityContext:
        allowPrivilegeEscalation: false
        capabilities:
          drop: ["ALL"]
```

For a Job, add `backoffLimit: 0` and `restartPolicy: Never`, so Kubernetes never relaunches a runner with a secret that was already used.

**Permissions.** The orchestrator's account needs `create` on `secrets`, plus `create` and `get` on `jobs`, in the runners' namespace. The RoleBinding lives there and names the account in the orchestrator's own namespace. The proxy's Secrets don't belong in the runners' namespace.

**Namespace policy.** Whoever can create Jobs can start any pod in that namespace. Once the template has the settings above, enforce the `restricted` Pod Security Standard:

```bash
kubectl label --overwrite namespace claude-runners pod-security.kubernetes.io/enforce=restricted
```

If the proxy shares this cluster, an admission policy must also refuse runner-namespace pods that target the proxy's nodes. Without one, move the proxy to a VM or another cluster.